A finance director at a credit union is asked to list what it costs to leave operations as they are. Salaries and software appear in the budget, but he suspects that larger costs never show up as line items. Anthropic's financial services guide to building autonomous AI agents says that manual approaches to financial services operations carry hidden costs, and that these compound annually. It names three. First, employees are buried in repetitive tasks. Second, customers leave for better experiences elsewhere. Third, compliance keeps getting more complex and more expensive. The director can use those three headings, which the guide groups under "The cost of the status quo", to organize his list, noting the guide's point that the costs build on themselves each year instead of staying flat.